Two coworkers sit down with Anthropic's agent-sdk-workshop repository, each with a chore they dislike. Inés, a product manager, turns raw changelogs into readable announcements by hand. Bram, from IT, answers the same employee questions day after day.

Both chores match ideas offered by the Freeform breakout, the workshop's build-your-own exercise. For Inés there is a release notes writer, which uses the `code` tools to read changelogs and the `writer` sub-agent, a helper agent, for polish. For Bram there is an internal help desk, a lighter version of customer-support aimed at employee questions.

Freeform pre-selects nothing, so each of them picks components in `config.py`, writes a system prompt from scratch and supplies mock data. They start with one tool category and a three-sentence prompt, then run `./workshop breakout freeform` from the repo root.